**Quick one: is every metric in the initiating-coverage scenario output table a 2029 figure?**

All but one. The scenario output table template in Task 2 of the initiating-coverage skill, part of the equity-research plugin in anthropics/financial-services, shows seven 2029E metrics for each of Bull, Base and Bear: revenue, EBITDA, EBITDA margin, net income, EPS (earnings per share), FCF (free cash flow) and FCF margin. The last row is different, since it gives cumulative FCF for 2025-2029. Revenue, EBITDA, net income and both FCF amounts are stated in $M, the margins are percentages, and EPS is a dollar figure in the form $X.XX.